**Q: My teammate and I share the same environment setup. My Claude Code says "Remote Control requires feature-flag evaluation", and his old install says "Remote Control is not yet enabled for your account". Are these two separate problems?**

They can be one problem under two wordings. "Remote Control requires feature-flag evaluation" appears when an environment variable that switches off feature-flag evaluation is set. Read the whole message, since it names the variable Claude Code found, and the right fix depends on which one it is. Claude Code versions before 2.1.154 reacted to that same configuration with "Remote Control is not yet enabled for your account". If your teammate runs a version that old with the same variable set, that would explain why Remote Control (continuing a local session from a phone or browser) fails for him with different text.